Exit surveys from the Claude SMB Tour, Anthropic's workshops for small business owners, ranked hearing how other owners had solved the same problem as the most-cited highlight after the guided build session. Attendees also asked for a shared repository of peer use cases more often than for any product feature. Lina Ochman, Anthropic's Head of U.S. SMB, concluded in September 2026: "The most effective teacher for a small business owner is another small business owner using AI to tackle similar challenges."